To run benchmarks, a Claude Code user working with Hugging Face can use `/hugging-face-evaluation`. For managing datasets the command is `/hugging-face-datasets`, and for fine-tuning large language models (LLMs) on cloud GPUs it is `/hugging-face-model-trainer`. All three commands come from the Hugging Face Skills plugin, whose Claude marketplace listing gives them in its instructions for use.

```
/hugging-face-evaluation
/hugging-face-datasets
/hugging-face-model-trainer
```